Existing specs, past research and meeting notes reach Anthropic's product-management plugin through its knowledge base connection, while design context and handoff come through a separate design connection. Both are MCP connections, the links by which the plugin draws on external tools, and both come included with it. The knowledge base tool is Notion, and the design tool is Figma.